Two teams at a pharmacy-supply wholesaler each wrote a sync job against the same Claude Enterprise tenant: one pulls user lists, and the other pulls session transcripts. Each job is throttled to 400 calls a minute, and both start getting 429 Too Many Requests responses when they overlap.

The Compliance API counts those calls together. All `/v1/compliance/*` endpoints share a rate limit of 600 requests per minute for each parent organization, and the two jobs total 800. For a standalone Claude Console organization, the limit is counted for each organization.

The teams should throttle their combined traffic to 600 requests per minute or less. The kind of transcript matters as well. Local session endpoints, for sessions on users' machines, count only against the shared limit. Remote session endpoints carry a second request budget on top of it, so those calls must fit within both.